Seats in a Claude Enterprise organization are assigned org-wide, with no equivalent at the level of an RBAC group, and invites are likewise an org-wide figure. A group-scoped activity series therefore carries no seat total, no pending invite total and no adoption percentages. When Get Activity Summaries (`GET /v1/organizations/analytics/summaries` in the Claude API, called with a `read:analytics` key) is filtered by `rbac_group_id`, expect null in `assigned_seat_count` and `pending_invite_count`, along with `daily_adoption_rate`, `weekly_adoption_rate` and `monthly_adoption_rate`.